The lead of a drone-mapping team notices that usage statistics from the team's coding assistant may be kept, although the company arranged for Anthropic not to store its prompts. She wonders whether the setup is broken.

The team runs Claude Code with API keys from a Commercial organization, meaning one under Anthropic's Commercial Terms of Service, as distinct from a consumer Claude account. In that configuration legacy zero data retention (Legacy ZDR) applies, so prompts and responses are not stored at rest after the response returns, except where needed to comply with law or combat misuse. One exemption explains what she noticed: if metrics logging is enabled in Claude Code, productivity data such as usage statistics is exempt from Legacy ZDR and may be retained. She should confirm which organization issued the keys and whether metrics logging is on. Claude Code on Claude Enterprise has a separate ZDR offering.